The event queue of a Claude Managed Agents session accepts input while the session is `running` or `idle` and processes it in order. A client has no need to wait for a response before sending its next message. Two situations are exceptions and accept only settle events. One is a session waiting on the client, marked `stop_reason: requires_action`, where a `user.message` is a 400 unless the session has async tools. The other is a session paused at its budget, marked `budget_reached`.